Coordinators, the agents that use another agent as a subagent on a self-hosted Claude Managed Agents server, aren't paused when their subagent is paused. The subagent's pause therefore doesn't protect the `/workspace` volume of a coordinator's session. The coordinators concerned are those whose sessions have the agent in `agent.multiagent` (`Agent.Multiagent` in C# and Go). Listing the paused agent's sessions won't reveal them, because that list leaves coordinators' sessions out.